**Covering every matter and invoice in a law firm review**

A spreadsheet holds only the matters and invoices that were entered into it, so a law firm review based on one can miss the rest. Claude Cowork's outside counsel review avoids that gap by pulling straight from the matter system, which puts all matters and all invoices in scope. The link that makes the direct pull possible is a connector, either iManage or NetDocuments.